A token count requested with `compaction` set describes the conversation exactly as it was sent in `messages`, not a summarized version of it. The `compaction` parameter, which makes `POST /v1/messages` summarize a conversation, is accepted in the counting call but has no effect on the number returned. This is how the Claude API's `POST /v1/messages/count_tokens` endpoint treats it.